For full control over a tool's input schema in the Anthropic Go SDK, you can write the schema directly as a Go value, with each property given as a nested map. In the code below, `handler` is the function that runs the tool.

```go
schema := anthropic.BetaToolInputSchemaParam{
	Properties: map[string]any{
		"city": map[string]any{"type": "string", "description": "The city name"},
	},
}

weatherTool := toolrunner.NewBetaTool("get_weather", "Get current weather for a city", schema, handler)
```

The assignment has a single variable on the left. The other two `toolrunner` constructors, `NewBetaToolFromJSONSchema` and `NewBetaToolFromBytes`, also produce an error, while the one that accepts this explicit schema, `NewBetaTool`, yields the tool alone.